The reply Claude just wrote becomes part of the next request, so the upcoming request size is roughly the last response's `usage.input_tokens` plus its `usage.output_tokens` (cached conversations also need the cache token fields). Pick a threshold under the model's context window and compare that total with it after each turn. Once the total is over the line, the application can ask for a summary, and any completed turn is a valid point to do so. This application-controlled timing defines on-demand compaction, the Claude API beta behind the `compact-2026-09-04` header.